Meera coordinates travel for a wedding party of relatives arriving by train from several Indian cities, and she keeps needing to know which trains are running late, which ones connect two stations, and whether seats remain. She already uses Claude and would like to ask it these questions directly.

The RailCore plugin, made by RailCore and listed in the Claude marketplace, is built for this. It gives live Indian Railways answers inside Claude. Its coverage includes train running status, station boards, trains between stations, seats, fares, coach position and PNR status, where PNR is the booking record of a ticket. It also offers saved trips and alerts. Meera can add RailCore from its marketplace listing through the "Add to Claude" button and then put her railway questions to Claude.